# Where to look for diagnostics: a decision guide for Claude Code 2.1.333

Claude Code 2.1.333, released November 30, 2026, changed what several logs and commands report. Pick the place to look by the question you have.

- **A background session would not start.** Read `daemon.log`. On macOS and Linux it began showing the start of the error, and a macOS folder refusal began pointing to Privacy & Security.
- **macOS refused the sandbox.** Read the error itself. For `sandbox_apply: Operation not permitted`, the message was improved to name another sandbox as the likely cause.
- **You want debug lines in the VS Code extension.** Use the output log at log level Debug. After start-up, Claude Code's debug lines were restricted to that level.
- **You want to follow the tool calls that Code Mode's code makes.** Use OpenTelemetry tracing. Code Mode became available in sessions with tracing on, and every such tool call got its own spans.
- **An MCP server is missing after an import on WSL.** Read the output of `claude mcp add-from-claude-desktop`. It was changed to skip and name servers that have values resembling Windows paths or that use unset variables, and to state the config file it imports from.
- **You need to know what a mod (an extension that hooks Claude Code's events) registers or intercepts.** Run `claude plugin validate`. It started listing the names spelled at `$.command.register`, `$.tool.register` and `$.agent.register` calls, along with mods whose `ui.key` hook may take Enter in the prompt box.